Ask Aya, the National Domestic Workers Alliance (NDWA) tool built on Claude, was designed with two privacy measures described in Anthropic's case study. One was a zero-data retention agreement with Anthropic. The other was a set of systems NDWA built to anonymize and aggregate conversations, which lets it track themes while respecting users' privacy. President Ai-jen Poo said worker organizations are "one of the last institutions that working people actually do trust," adding, "and so it's worth not having that data, because it's worth more than anything."